**Does Anthropic vet or approve the skills in a GitHub repo before my Managed Agents agent loads them?**

No. Claude Managed Agents loads `.claude/skills/` content from a repository mounted with the `github_repository` resource (cloud sandboxes only) at session start, with no review step. Those skills are instructions to the agent, so the repository is part of your trust boundary. Anyone who can commit to it can add or edit them, whether through a merged external pull request, a compromised dependency or a contributor's own commit. Session tools such as `bash` and `web_fetch` give injected instructions real capability: running shell commands and fetching URLs. Mount only repositories you trust, and audit `.claude/skills/` yourself before mounting one that accepts external contributors.